**Q: A manual release of `claude-agent-sdk` skips the tests and goes straight to PyPI, right?**

It doesn't skip them. Once a manual release of the Claude Agent SDK for Python is started from **Actions → Publish to PyPI** with a version entered, the workflow runs the full test suite on Python 3.10–3.13 along with lint checks. Only when those succeed does it call `build-and-publish.yml`, the reusable workflow shared with the automatic release path. That workflow checks the version first, and then it builds the package, publishes it, pushes, tags the release and creates a GitHub Release.